A sales director preparing a monthly review is tired of summaries that do not match what customers actually received. She wants one page tied to the real quotes.

The quote-build skill in Claude for Manufacturing produces the Sales command-center page as the closing step of Chain 1, the plugin's gated quoting sequence. The page shows commercial performance for the period. It carries the intake record and the quote by reference, so it reads from what was actually sent and not from a separate summary of it.

The page is produced as an artifact that the user places, and nothing is written to any system. If she needs a version for a customer, the customer-facing version carries no margin line. The skill points to `shared/command-center.md` for the details.